**PowerPoint refuses to open a deck I pulled from a chat with the Compliance API. Corrupt download?**

Look at the bytes before assuming corruption: you may be holding plain text. claude.ai stores some documents attached to chats, for example Word files, PowerPoint files and some PDFs, as the text it extracted from them. For those documents, the file content endpoint of the Claude Enterprise Compliance API returns the extracted text under the original file name, and the original document is not available through the Compliance API, so downloading again won't produce the slides.

The labels can mislead you. The file name, the `mime_type` field and the `Content-Type` header may all still name the format the user uploaded. Decide how to open or process a file by inspecting the returned bytes rather than its name or declared type.